**Webhook operations in the Linear GraphQL API**

`webhookCreate` registers a new webhook in Linear, and its input has the fields `url`, `teamId`, `allPublicTeams`, `resourceTypes`, `secret`, `enabled` and `label`. The `linear-api` skill in Anthropic's claude-tag-plugins repository lists it alongside two queries, `webhooks(first)` for listing and `webhook(id)` for fetching one, and two more mutations, `webhookUpdate` for changing a webhook and `webhookDelete` for removing it.

```graphql
webhooks(first)
webhook(id)
webhookCreate(input: {url, teamId, allPublicTeams, resourceTypes, secret, enabled, label})
webhookUpdate(id, input)
webhookDelete(id)
```